**Q: My slash command already has usage comments inside it, so I can skip a README, can't I?**

The command-development skill in Anthropic's plugin-dev plugin advises otherwise: "Commands should have companion README files." Its template for a Claude Code slash command opens with the command name as a heading and a brief description of what the command does. Ten sections follow, in this order: Installation, Usage, Arguments, Examples, Configuration, Requirements, Troubleshooting, Contributing, License and Support.

Within the template, Arguments marks each argument as required or as optional with its default. Examples has one basic and one advanced case. Support lists placeholder entries for issues, docs and an email address.